A business owner who adds Shopify, Ramp, Expensify, a payroll system or a different ledger to a month-end close gets more systems reconciled without a different procedure. Five things hold steady: the order of reconciliation, the written profit and loss narrative, the layout of the close packet, the detection of duplicates, and the treatment of split transactions. This is how month-end-prep is designed. It is a skill in the Small Business plugin that Anthropic publishes in its knowledge-work-plugins GitHub repository.